**Design Note: A Low-Latency Reader That Shares the Compliance API Rate Limit**

**Scope.** A production Claude Compliance API integration has to settle how it consumes the Activity Feed, how its output is correlated with a SIEM (security information and event management system), and where long-term copies of activity and content live. These choices stand apart from the endpoints. This note settles feed consumption and the request budget, leaving the other two open.

**Decision.** The reader will use cursor-driven incremental reads, in which a cursor taken from one response is persisted and supplied on the next request. Three conditions point this way. The team wants activities ingested as soon as possible after they occur, it does not want to re-read pages it has already drained, and it has a durable database to hold the cursor between runs. Window polling, the alternative that queries timestamp ranges, is a better match for scheduled, stateless jobs.

**Cursor handling.** The cursor column is plain text. Cursor values are opaque, so no code may split them or extract meaning from them.

**Request budget.** The limit is 600 requests per minute per parent organization. Every key, every linked organization, and every `/v1/compliance/*` endpoint draws from that one pool. As an illustration, if other jobs across the linked organizations together make 400 Compliance API calls in a minute, 200 remain for this reader, whichever key it uses. Setting `limit` to its maximum of 5,000 keeps the number of calls per backlog low.

**Session endpoints.** A later transcript job must account for one more constraint. Remote session endpoints carry a second request budget in addition to the 600 per minute. Local session endpoints have no such second budget.